**Archived sessions on a self-hosted Claude Managed Agents server**

An archived session is kept just like any other session: the self-hosted Claude Managed Agents server never deletes a session because of its age. Both the session and its history remain in your database until you delete them yourself. When you delete through the API, the session and its history leave the database, but the server holds on to the session's ID. Expect that the server can refuse the request if the session is running at the time.